Owen, a real-estate photographer, is testing a listing-caption skill in Cowork. He wants to look over the outputs and send back comments, but nothing opens on screen by itself.

The skill-creator skill in Anthropic's anthropics/claude-plugins-official repository explains that Cowork has no browser or display. When Claude generates the eval viewer, the review page produced by `eval-viewer/generate_review.py`, it is told to use `--static <output_path>`. That option writes a standalone HTML file instead of starting a server. Claude then offers Owen a link he can click to open the file in his own browser.

Feedback also works differently. With no running server, the viewer's "Submit All Reviews" button downloads `feedback.json` as a file. Claude reads Owen's comments from that file, and it may have to request access first.